A TypeScript app for field inspectors reads properties off `parsed_output` right after calling `client.messages.parse()`. One report crashes it on a null value, although the call itself threw nothing.

The app uses structured outputs on the Claude API, which hold replies to a schema, and models later than Claude 5.5 can stop with `schema_enforcement_failed` when a reply doesn't match. At that stop, a response whose `content` lacks a `text` block yields `parsed_output` of `null` in the TypeScript SDK and `None` in the Python SDK. The app should look at `stop_reason` before reading the field.

Streaming code in either language needs similar care. The final message from a stream helper can close with a `tool_use` block, Claude's request to call a tool, whose `input` is incomplete. That call should not be run; the response should be discarded.